**Bit confused by the admin APIs for Claude Enterprise. Some days I need to rein in a member's spending, other days my boss wants a cost breakdown. Same tool for both?**

Those are two jobs with different APIs. Controlling spend belongs to the Spend Limits API, which is for Claude Enterprise organizations only. With it you put a spend limit on each member, see which level a member's limit is inherited from, and review or act on the requests members send for a higher limit. Reporting belongs elsewhere: for usage and cost broken down by user or grouped into time buckets, turn to the Analytics APIs or the Usage and Cost Analytics API. So your boss's breakdown comes from the analytics side, and changing what someone may spend goes through spend limits.